**Claude Code 2.1.0: cut-off responses and denied permissions**

Claude Code 2.1.0 improved its handling of two interruptions. When a response is cut off by the output token limit, the tool has Claude continue automatically instead of showing an error message. When subagents, which run through the Task tool, are denied a permission, they continue working, which allows them to try alternative approaches.